**Q: I'm new to this. The vendor of our MCP server says their login service has no discovery document. How do I tell Claude Desktop where to send people to sign in?**

Enter the endpoints yourself. In the Enterprise Admin Console, set the managed MCP server's **OAuth** menu to **Bring your own client**, then fill in **Authorization URL** and **Token URL** with the identity provider's two HTTPS endpoints. They always go in as a pair, so supply both. If you can't find the two fields, look at **Tenant ID** and **Authorization server**: the URL fields are hidden when either of those is set.